Overnight, a print shop's agent prepares the next day's job files. One run stopped midway, waiting on a yes or no, and the developer is tempted to write a line that says yes to everything. In Claude Managed Agents, that wait comes from the toolset's permission policy:

```typescript
default_config: { enabled: true, permission_policy: { type: "auto" } }
```

Under `auto`, a tool call can pause for your approval. The application's event loop, the TypeScript code that reads the session's event stream, is what answers it.

The developer's shortcut is ruled out: never answer `allow` to every paused call. When nobody is watching the run, as at the print shop overnight, the loop should answer `deny`. The loop also has to be listening in time. The stream delivers only events that occur after it opens, so open it before sending the message that starts the work.